A podcast service starts ten show-notes workers at once. To save calls to its identity provider, it fetches one signed token and hands the same copy to all of them. One worker reaches the Claude API, and the other nine are refused.

The workers use Workload Identity Federation (WIF), where a JWT assertion is exchanged for an Anthropic access token. An assertion carrying a `jti` claim can be exchanged only once for each issuer, and Anthropic rejects a repeat exchange with the same `jti` as a replay. The shared token has a `jti`, so the first exchange uses it up.

The direct fix is to give each exchange a fresh assertion with its own `jti`. The check itself is controlled by the federation issuer's `check_jti` field, which is enabled by default. Assertions that have no `jti` claim are not subject to the single-use check.